Skills and Connectors is a feature of Runlayer, the AI security and enablement platform powered by Claude. It gives both employees and agents approved access to a catalog of skills and more than 200 MCPs (Model Context Protocol integrations). Runlayer's stated purpose for the feature is to let employees and agents take on real work in the business systems they already use.